The Dynatrace MCP Server, listed in the Claude marketplace as a deprecated plugin for accessing Dynatrace observability data, has three tools with Davis in their names:

```
chat_with_davis_copilot
list_davis_analyzers
execute_davis_analyzer
```

One is named for chatting with Davis Copilot. The other two concern Davis analyzers, with one named for listing them and one for executing an analyzer. The package is no longer maintained.